**Can I reshuffle train and test each round? Seems fairer than sticking with one draw.**

No. When hill-climbing a Claude-powered app on an eval, the split is fixed once and not changed. Test is meant to hold cases that the analyzer, the step reading transcripts to propose changes, has never opened, and a reshuffle would move cases it already read into test.

The window for a new draw comes early. Right after the baseline, which is the run of the unmodified app on the full set, compare the train mean with the test mean. They should agree within noise. If they don't, re-draw the split before round 1, at random and stratified by `tags[0]`. From then on, keep it.